**Decision guide: schedule it, build it, or use a workbench**

A university team that wants Claude to do more than answer single questions can choose among several Anthropic products. Three of them are Claude Cowork, the Claude Developer Platform, and Claude Science, and the nature of the work points to the right one.

**If the work repeats, look at Claude Cowork.** A recurring task is set up one time, and Claude then runs it on the schedule the user picks. Anthropic gives three academic examples: a weekly digest of papers in one's field, summaries compiled from notes, and reminders drafted from a grant calendar.

**If the tool has to live in the university's own software, look at the Claude Developer Platform.** It is meant for building AI into research tools, course platforms, or campus systems. The Claude API is the means of access, and Anthropic names faculty developers and university IT teams as the people who use it to integrate Claude into custom applications and existing workflows.

**If the work is scientific analysis, look at the Claude Science app.** Anthropic describes it as an AI workbench for scientists. The app brings together tools that researchers commonly use, gives flexible access to computing resources, and produces auditable artifacts. It also searches databases, runs analyses, and traces each step from data wrangling through to publication.

**On data handling,** Anthropic's higher education page makes three statements. It says Claude meets the compliance requirements that higher education institutions have for student data. It says Anthropic uses data to train or improve its models only when given permission. It also says Anthropic's security standards are designed to meet institutional compliance needs.